# Timeline: From Finished Draft to Running Tests in skill-creator

The skill-creator skill (anthropics/claude-plugins-official) sets an order of events for Claude once a skill draft has been written.

**After the draft.** Claude writes two or three test prompts that sound like something a real user would say, shows them to the user, and asks whether they look right or whether more should be added.

**Saving the cases.** The test cases go into `evals/evals.json`, a file with a `skill_name` and an `evals` array:

```json
{
  "skill_name": "example-skill",
  "evals": [
    {
      "id": 1,
      "prompt": "User's task prompt",
      "expected_output": "Description of expected result",
      "files": []
    }
  ]
}
```

No assertions, the checks evaluated against a run's outputs, are written yet. The full schema, including the `assertions` field added later, is in `references/schemas.md`.

**Entering the evaluation sequence.** Running and evaluating test cases is one continuous sequence, and Claude is told not to stop partway through. It must not use `/skill-test` or any other testing skill.

**Step 1, in a single turn.** Each test case gets two subagents launched together: one with the skill and one baseline for comparison. Starting the with-skill runs first and returning for baselines later is ruled out, because launching everything at once lets it all finish around the same time. The with-skill subagent receives this task:

```
Execute this task:
- Skill path: <path-to-skill>
- Task: <eval prompt>
- Input files: <eval files if any, or "none">
- Save outputs to: <workspace>/iteration-<N>/eval-<ID>/with_skill/outputs/
- Outputs to save: <what the user cares about — e.g., "the .docx file", "the final CSV">
```

**While the runs are in progress.** This is when Claude drafts the assertions it held back earlier.